**`auth_success` and `elicitation_dialog`**

`auth_success` and `elicitation_dialog` are two of the four matchers that the claude-automation-recommender skill, in the claude-code-setup plugin, lists for Claude Code Notification hooks. A matcher selects which type of notification causes the hook's command to run. The `auth_success` matcher triggers when authentication succeeds. The `elicitation_dialog` matcher triggers when an MCP tool needs input. The other two matchers on the list are `permission_prompt` and `idle_prompt`.